After the redirect, a crossword-subscription site shows its members' page, and the developer is tempted to call the Claude-account login finished. A page that loads says little about what happened on Claude's side.

Sign in with Claude, a beta service, has two things to check during a test. Run the flow as a test user, meaning someone on the OAuth app's **Test users** list in the Claude Console. The person who created the app is on it already. On Claude's approval page, where the user approves the sign-in, look for the app's name as entered in the Console. Then inspect the token response and confirm that it holds an `id_token`. When the crossword site's name appears and the `id_token` is present, the test shows what it should, and publishing the app for review comes next.